# Exercises: is this fallback request valid?

These problems concern server-side fallback on the Claude API (beta, header `server-side-fallback-2026-07-01`). Its `fallbacks` field names the models that retry a request after a safety classifier refusal.

**1. A list has four entries.** Invalid. The range is 1–3, and anything else gets a 400 error. Valid entries run in order with one attempt apiece.

**2. One entry uses an alias that resolves to the requested model.** Invalid. After aliases resolve, an entry must differ from the requested model and from its neighbors in the list. It must also be among the requested model's permitted fallback models.

**3. An entry looks like this.**

```json
{ "model": "<permitted fallback model>", "system": "Be brief." }
```

Invalid, with a 400 error. Only `model`, `max_tokens`, `thinking`, `output_config`, and `speed` are entry keys.

**4. An entry sets `thinking` to the type `between_tools`.** Invalid, as entries can't use that type.

**5. A Claude Sonnet 5.5 request uses `between_tools` and falls back to Claude Sonnet 5.** The attempt runs with `thinking: {"type": "disabled"}`, and no thinking text is returned.

**6. Which requested models support the feature?** The Opus models are `claude-opus-5-6`, `claude-opus-5-5`, and `claude-opus-5`. The Sonnet models are `claude-sonnet-5-6` and `claude-sonnet-5-5`. The Fable models are `claude-fable-5-2`, `claude-fable-5-1`, and `claude-fable-5`. The Mythos models are `claude-mythos-5-2` and `claude-mythos-5-1`.

**7. An image with `"oversized_image": "error"` fits the requested model but is oversized for a listed one. When is that found?** It's found up front, because the image is checked against all listed models. The target size in the error fits every one of them. Under `"default"` routing, a model that would resize the image is dropped instead.